A build engineer has a release due tomorrow, and one service still calls `unstable_v2_createSession`. There is no time for a rewrite, so she looks for the newest package version on which the code keeps working and wonders whether some early 0.3 release would do.

None would. TypeScript Agent SDK 0.2.x is the last version that includes the V2 session interface, the experimental `send()`/`stream()` API. The package version jumped from 0.2.x directly to 0.3.142, the release that removed V2, so the pin and the removal version mark one and the same boundary. Pinning the major and minor version installs the last V2-compatible release:

```bash
npm install @anthropic-ai/claude-agent-sdk@0.2
```

The pin keeps the service on an API that is no longer supported. Moving to 0.3.142 later requires migrating to `query()`.